**Who can use Claude in Chrome on 3P**

Claude in Chrome, Anthropic's browser extension, is available in Claude Desktop on third-party (3P) only to organizations managed from the Enterprise Admin Console. The reason is that it relies on the work-account sign-in to Claude Desktop, and only those organizations use that sign-in. If the app's configuration comes from MDM, a local file, or a bootstrap server, use the built-in browser instead, which gives tasks and Code sessions a **Browser** pane.